A model id lacking the `claude` prefix, whether for the default, side-request, alias or subagent model, is ignored when it appears in a user's own settings next to a gateway address. The same holds for a `CLAUDE_CODE_AUTO_COMPACT_WINDOW` value below 200K, where `/autocompact` is the replacement to use. Both rules arrived in Claude Code 2.1.332 and apply to the Code tab of Claude Desktop on Anthropic's API.